A veterinary clinic's scheduling tool needs Claude to request terminal commands that archive old appointment exports. The team's request template has a blank line for an `anthropic-beta` header, and the developer can't find a value to put there. For the Claude API's bash tool the line can stay empty: the current version, `bash_20250124`, requires no beta header. It is accepted by Claude Sonnet 3.7, which is retired, and by every model since, which covers all current Claude models. The bash tool is a client tool, so Claude names a command and the clinic's own code runs it.

```python
client = anthropic.Anthropic()

response = client.messages.create(
    model="claude-opus-5-6",
    max_tokens=1024,
    tools=[{"type": "bash_20250124", "name": "bash"}],
    messages=[
        {"role": "user", "content": "List the export files in this directory."}
    ],
)
```

This Python SDK call is the whole request, with no extra header.